**Two hand deletions, two different results**

A developer of a salon-booking tool removed an agent and archived a service account by hand, though both were still declared in Terraform. The next `terraform plan` stopped with an error on the service account, where she had expected an offer to rebuild it.

Normally, when an object that the Anthropic Terraform provider manages is deleted or archived outside Terraform, the next plan warns that the object is gone and proposes to create it again. The agent falls under that rule.

One exception depends on the credential. A federation profile or a login that lacks the `org:admin` OAuth scope gets an error in place of the warning for service accounts, workspace service accounts, and federation resources. If a plan errors on one of these three after an outside deletion, check whether it ran under such a profile or login.